Take the label `cost_code` set to `CC-4410` on a claude.ai project. `CC-4410` is the code itself, known as the value. `cost_code` is the category that reports are built around, known as the tag key, although in claude.ai it is called a tag. Some tag keys keep a list and allow only what is on it, while others take any valid value. Together the key and value form a project tag, a beta feature of Claude Enterprise.